**Keeping a scheduled deployment when you retire an agent in Terraform**

A Claude Managed Agents deployment doesn't survive the destruction of its agent. With the Anthropic Terraform provider, destroying an agent permanently archives both the agent and its deployments, so a deployment that should remain has to be moved to a new agent before you run `terraform destroy`. That behavior belongs to the `anthropic_beta_agent` resource. If the goal is to end one deployment's schedule, destroy its `anthropic_beta_deployment` resource, knowing that this archive is also permanent. Both types use a beta API.